Getting as many as 300k output tokens from a Claude model takes three things. First, the request goes through the Message Batches API. Second, the model is a supported one: Claude Sonnet 4.6, Sonnet 5 or Sonnet 5.5; Claude Opus 4.6, Opus 4.7, Opus 4.8, Opus 5 or Opus 5.5; or Claude Haiku 5.5. Claude Fable 5.1 is absent from that group. Third, because the feature is in beta, the request carries the beta header `output-300k-2026-03-24`.